The product filter on Claude Enterprise Analytics API cost and usage reports, `products[]`, leaves out Chat and Cowork unified (Cowork's features in claude.ai chat) unless its value is listed:

```
products[]=chat&products[]=cowork&products[]=chat_cowork_unified
```

Once a user starts using Chat and Cowork unified, their usage moves out of the chat and Cowork figures, while earlier days stay where they were. Total token usage, total cost, and overall active user counts for the organization do not change.